A freelance developer has a client, a real estate agent, who wants her agency's colors framing her face whenever she joins a video meeting. He needs a worked example of putting graphics on top of one person's video.

The Zoom plugin in Anthropic's knowledge-work-plugins GitHub repository, under `partner-built/zoom-plugin`, has one. Its zoom-apps-sdk skill includes `examples/layers-camera.md`, a guide to camera mode in the Zoom Apps SDK Layers API. Camera mode overlays an app's content on the user's own camera feed, which suits virtual camera effects, branded frames and interactive overlays.

The guide covers a quick start, a retry pattern for an initialization delay that it marks as critical, a branded frame, a name tag overlay, webview overlays and exiting the mode. The developer can adapt the branded frame example, which draws a border and a bottom bar carrying a company name.